The k12-lesson-differentiation skill in Anthropic's anthropics/k12-teacher-skills repository works without the Learning Commons Knowledge Graph (KG), a connector that supplies academic standards. If the KG is not connected, Step 2 tells Claude to proceed from best knowledge, to invent no KG citations, and to add this footer to the teacher plan: "Generated without the Learning Commons KG. Standard text, prerequisite grounding, and misconceptions reflect general best practice."